**CLAUDE.md as a home for repeated review findings**

CLAUDE.md is the file that Claude reads at the start of every Claude Code session. It can hold rules for Claude, including rules that come out of code review. When the reviewer, such as Claude Code's `/code-review` command, flags the same issue a few times, it might be a good idea to write a rule about that issue in CLAUDE.md.